**Ineligible** is the badge the Claude Console puts on the **Enterprise Frontier Safeguards** card for an existing workspace on **Legacy ZDR**. On Claude Platform on AWS, an organization with a Legacy Zero Data Retention (ZDR) arrangement therefore has to create a new workspace to use Enterprise Frontier Safeguards (EFS, in beta), selecting the card during creation. Traffic remains on the existing workspaces until the check of the new EFS setup is finished.